**When I validate my whole Claude Code marketplace, does it only look at the catalog file, or does it inspect my plugins' manifests as well?**

It looks at both, for plugins stored inside the marketplace. Running `claude plugin validate ./my-marketplace` checks `marketplace.json` and also the `plugin.json` manifest of each relative-path plugin, meaning an entry whose `source` is a path such as `"./plugins/my-first-plugin"`. Problems in a manifest are reported in this form:

```
plugins[N] plugin.json → <field>: <message>
```

The `plugins[N]` part points to the entry in the `plugins` array, followed by the field and the message. The check is limited to relative-path plugins because the command reads only files inside the marketplace directory. Claude Code first fetches a `github`, `git-subdir` or other remote source when the plugin is installed.